Scheduled, monitored crawls are the reason to send a finished Scrapy spider to Scrapy Cloud. A Claude Code user who has built a spider with the Zyte Web Data plugin can make that deployment from the same plugin, according to its listing on the Claude plugin marketplace. The step applies to spiders that are already finished, and the command that performs it is:

```
/scrape-deploy
```